When an edit is going to invalidate the Claude prompt cache anyway, timing it for a natural break, for example the first request following a compaction, is the advised approach. Good timing is not always enough, though. A request with a modified system prompt or modified `tools` may still be rejected with a 400 error, so those edits should go in `messages` where the platform allows it. The rejection comes from the prefix check, which some Claude models run.